Renaming one field in a hotel booking system means touching the guest-facing site and the reservations server, which live in two GitHub projects. The developer has been starting a separate agent run for each and copying notes between them. One Claude Managed Agents (beta) session can mount both. Its `resources` array, the list of things attached to the session, accepts several `github_repository` entries, and each entry has its own `url`, `mount_path` and `authorization_token`. With the Anthropic PHP SDK:

```php
$resources = [
    [
        'type' => 'github_repository',
        'url' => 'https://github.com/org/frontend',
        'mount_path' => '/workspace/frontend',
        'authorization_token' => 'ghp_your_github_token',
    ],
    [
        'type' => 'github_repository',
        'url' => 'https://github.com/org/backend',
        'mount_path' => '/workspace/backend',
        'authorization_token' => 'ghp_your_github_token',
    ],
];
```

Handing this array to `$client->beta->sessions->create` as `resources` puts the site at `/workspace/frontend` and the server at `/workspace/backend` in the same session.